**MCP resources in the Automox MCP server**

The Automox MCP (Model Context Protocol) server for Claude provides 14 MCP resources in addition to its tools and workflow prompts. Among these resources are interactive MCP App UIs, that is, interactive user interfaces. The Claude marketplace listing names five uses for them: compliance triage, patch-approval review, policy blast-radius review, remediation-apply review and RBAC (role-based access control) access certification.